Luis sets up chat the moment his Windows greeter bot launches, ahead of a book club's Zoom call. Chat setup fails every time, and the greeting is never posted.

He is asking too early. In the Zoom Windows Meeting SDK, the chat controller (`IMeetingChatController`, obtained from `GetMeetingChatController()`) is unavailable unless the app is in a meeting, meaning status `MEETING_STATUS_INMEETING`. The chat example in the partner-built Zoom plugin, in Anthropic's knowledge-work-plugins repository, lists this as a common pitfall.

The example waits for that status in the meeting status callback. Only then does it run its own helpers: `initializeChat`, which gets the controller and sets the event listener, and `sendMessageToAll`, which builds and sends a message.

```cpp
void onInMeeting(IMeetingService* meetingService) {
    initializeChat(meetingService);
    sendMessageToAll(L"Hello everyone! Bot has joined the meeting.");
}

void MeetingServiceEventListener::onMeetingStatusChanged(
    MeetingStatus status,
    int iResult
) {
    if (status == MEETING_STATUS_INMEETING) {
        onInMeeting(g_meetingService);
    }
}
```